Payday is still 10 days off, and a line cook can't work out why his checking balance is already so low.

Personal Finance in Claude, announced in beta by Anthropic on November 5, 2026, lets him ask "Where did my money go this month?" Claude adds up spending across the accounts he connected and sorts it by category. In Anthropic's own example, the total is $4,309.37, with more than half going to rent and utilities and $1,024.51 to food and drink.

Follow-up questions go further: "Is that more than usual?", "Anything else I'm missing?" and "So what's left before payday?" In that example, Claude checks previous months, points to a membership renewal, lists four payments due from checking before payday, and reports $1,393.22 remaining.